Developers building agents, tools, structured output, streaming or multi-agent apps with Pydantic AI may want current patterns, decision trees and a record of common pitfalls. One Claude marketplace listing on claude.com says it supplies those things, promising "Up-to-date patterns, decision trees, and common gotchas for agents, tools, structured output, streaming, and multi-agent apps." That listing belongs to the plugin named Pydantic AI.